A holding company runs two brands, a pet-food quiz and a garden planner, in separate workspaces on Claude Platform on AWS. The pet-food developer's IAM policy omits every usage and cost permission, yet after signing in to the web interface she reads out the garden planner's spending.

Her access comes from `aws-external-anthropic:AssumeConsole`, the action that lets a principal open the Claude Console. A session there spans the whole organization, and some pages bypass IAM action checks. On those pages either Claude Console role, Admin or Developer, sees the whole organization's usage, cost, and rate limits, whatever the IAM policies allow. The Admin role goes further: it sees request metadata on the **Logs** page and can change settings outside IAM, such as spend limits for the organization and for each workspace. Tighter route permissions will not hide these pages, so the control is who receives `AssumeConsole`.